The `workflow_run.*` event types in Claude Managed Agents (beta) report on a dynamic workflow run, which is a run that an agent starts from a workflow it writes itself. The family includes `workflow_run.status_running`, `workflow_run.status_idle`, `workflow_run.error` and `workflow_run.phase_started`. They reach a client by two routes: they appear on the stream of the session's primary thread, and listing the session's events returns them too. Webhooks are not a third route, because none of these events has one.